Asking for JSON in the prompt is the alternative when structured outputs (the Claude API feature that confines response text to schema-matching JSON) can't be used. On tasks that take a few reasoning steps, Claude Sonnet 5.5 then often writes its working in the response text and puts the JSON last. The answer inside that JSON is usually right. The trouble lies in parsing: code that assumes the entire response is JSON fails on the preceding prose.